Part 1 of the cold-start interview in Anthropic's Commercial Counsel plugin (`commercial-legal`, repository anthropics/claude-for-legal) is titled "The team" and takes 2-3 minutes. Its `cold-start-interview` skill calls what the company does "the single most important context," because a SaaS vendor's playbook, a hardware distributor's playbook and a services firm's playbook are completely different. The user need not type it out: a link to the company website, about page, Wikipedia article or latest 10-K will do. A one-sentence version also works, covering what they sell, to whom, and how (direct sales, channel, marketplace or subscription).